Which closing stage a siege run goes through depends on whether its final goal was certified while the rounds were under way. If it was, the run takes the SHORT proof tail. The alternative is the FULL proof tail, and two settings of `/math-proof:siege` in Claude Code's math-proof plugin govern it: REFINE_STEPS, which is 2 by default, and MAX_COMMIT, which is 9 by default.